Kwame keeps a spreadsheet of who should hold which role in Claude, who has left the company, and which engineers belong in Claude Console versus the Enterprise organization. He updates everything by hand, even though the company's login directory already holds this information in groups.

With single sign-on (SSO) enabled, the additional provisioning features fit his case. The guide "Set up JIT or SCIM provisioning," which includes enabling group mappings, is meant for organizations that need to:

- assign roles or seat tiers automatically from Identity Provider (IdP) group membership;
- use SCIM directory sync for automatic provisioning and deprovisioning;
- control which users are provisioned to each of several organizations, such as a Team or Enterprise organization and a Console organization linked to the same parent.

Basic Just-in-Time (JIT) provisioning adds users at first login with the User role by default, so Kwame needs the fuller configuration.